File creation is a setting in Claude that must be enabled before Claude can produce an extended version of a spreadsheet with working formulas. A user who plans to upload an inherited model and have Claude add new quarters to it should check that file creation is turned on in settings. Claude Academy lists this as required context for the task of understanding and extending an inherited spreadsheet.